**At what point does the code actually exist in the container when a Claude Managed Agents session has a GitHub repo attached? And what can the agent do with it?**

It is there before the agent does anything. A `github_repository` session resource is cloned into the container during initialization, ahead of the agent's execution. From then on the agent can read, edit, commit and push, running `git` through the `bash` tool. With a fine-grained token, pushing needs `Contents: Read and write`, since `Contents: Read` allows cloning only.

Repositories are also cached, which means later sessions that use the same repository start faster.